# Review thread: error messages for a Claude Academy enrollments client

A pull request adds this Python helper to a tool that calls the Admin API endpoint `GET /v1/organizations/academy/enrollments`, which lists members' Claude Academy course enrollments.

```python
def explain(status):
    if status in (400, 401, 403):
        return "Bad credentials"
    if status == 404:
        return "Wrong URL"
    if status == 429:
        return "Retry immediately"
```

**Reviewer on 400, 401 and 403:** These three have separate causes. A 400 reading `this endpoint is not supported for this organization type` says that the key's organization isn't a Claude Enterprise organization. A 401 says that the key isn't an Enterprise Admin API key, was disabled or deleted, or arrived incomplete. Console Admin API keys and Developer API keys don't work. A 403 reading `Missing required scopes. Got: {scopes} Needed: {scopes}` points to a key without `read:academy`.

**Reviewer on 404:** Two conditions produce an identical 404. One is a key for a parent organization, solved by a key created in claude.ai in the organization whose enrollments are wanted. The other is HIPAA readiness being enabled, which has no solution because the endpoint isn't available to that organization.

**Reviewer on 429:** The endpoint has its own limit in addition to the Admin API's rate limit, so an instant retry is wrong.

The revised version:

```python
HINTS = {
    400: "Use a key from a Claude Enterprise organization.",
    401: "Send the whole of an active Enterprise Admin API key.",
    403: "Create a key with the read:academy scope.",
    404: "Check for a parent organization key and for HIPAA readiness.",
    429: "Wait retry-after seconds, retry, send one request at a time.",
}
```